An inventory system for a bike shop lacks unit tests, and its developer wants Claude to read the code and write test files. The text editor tool fits, since it lets Claude view, create and edit text files. The remaining question is which identifiers to put in the request.

For Claude 4 and later models, the tool type is `text_editor_20250728`, and it is paired with the tool name `str_replace_based_edit_tool`. Both go in the `tools` list of a Messages API call, as in this Python SDK request:

```python
client = anthropic.Anthropic()

response = client.messages.create(
    model="claude-opus-5-6",
    max_tokens=1024,
    tools=[{"type": "text_editor_20250728", "name": "str_replace_based_edit_tool"}],
    messages=[{"role": "user", "content": "Write unit tests for stock.py."}],
)
```

Claude's `tool_use` blocks, its requests to run a file command, carry `str_replace_based_edit_tool` in their `name` field. The application runs those commands in its own environment.